**Q: My workflow depends on parallel subagents. I assume Opus 4.7 delegates as readily as Opus 4.6, so no prompt changes are needed?**

That assumption is mistaken. Anthropic said on April 16, 2026 that Claude Opus 4.7 spawns fewer subagents by default than Opus 4.6 and tends to be more judicious about when to delegate work to them. If your use case benefits from parallel subagents, such as fanning out across files or independent items, Anthropic recommends spelling that out. Its example prompt reads:

"Do not spawn a subagent for work you can complete directly in a single response (e.g., refactoring a function you can already see). Spawn multiple subagents in the same turn when fanning out across items or reading multiple files."